A chart-digitizing app stores label positions as fractions from 0 to 1. Its developer tried asking Claude for normalized numbers and got poor results.

Absolute pixel coordinates are the format to request from Claude, with normalization done in code. The Python function `to_relative_coordinates` takes the uploaded image's dimensions, recovers the size Claude processed, and divides by that resized size. Defaults suit standard-tier models; high-resolution-tier models need `max_edge=2576` and `max_tokens=4784`.

```python
import math

def resized_size(width, height, max_edge=1568, max_tokens=1568):
    def fits(w, h):
        return (
            math.ceil(w / 28) * 28 <= max_edge
            and math.ceil(h / 28) * 28 <= max_edge
            and math.ceil(w / 28) * math.ceil(h / 28) <= max_tokens
        )

    if fits(width, height):
        return (width, height)
    if height > width:
        resized_h, resized_w = resized_size(height, width, max_edge, max_tokens)
        return (resized_w, resized_h)
    aspect_ratio = width / height
    lo, hi = 1, width
    while lo + 1 < hi:
        mid = (lo + hi) // 2
        if fits(mid, max(round(mid / aspect_ratio), 1)):
            lo = mid
        else:
            hi = mid
    return (lo, max(round(lo / aspect_ratio), 1))

def to_relative_coordinates(
    x, y, original_width, original_height, max_edge=1568, max_tokens=1568
):
    resized_w, resized_h = resized_size(
        original_width, original_height, max_edge, max_tokens
    )
    return (x / resized_w, y / resized_h)
```